**Q: I assumed the ICD-10 connector in Claude just serves the WHO's international list. Is that right?**

Not quite. ICD-10 is based on the World Health Organization's classification system, but Claude's ICD-10 connector covers the two code sets used in the United States healthcare system. The first is ICD-10-CM (Clinical Modification), used for diagnosis coding; WHO authorized it, and the CDC's National Center for Health Statistics (NCHS) developed it. The second is ICD-10-PCS (Procedure Coding System), which CMS developed for coding inpatient procedures. Both are HIPAA-mandated standards that took effect on October 1, 2015, and both are updated every year.